**Keys, variables and value formats in self-hosted Claude Managed Agents**

Every setting of a self-hosted Claude Managed Agents server has a key in the YAML settings file, and most have an environment variable as well. The two names follow one rule.

A key is written with dots, and each dot marks one level of nesting. `logging.level` is the `level` key inside the `logging` section:

```yaml
logging:
  level: debug
server:
  shutdown_delay: 30s
```

To derive the variable, start with `CMA_`, capitalize the key, and replace each dot with two underscores. The two keys above become `CMA_LOGGING__LEVEL` and `CMA_SERVER__SHUTDOWN_DELAY`. The single underscore inside `shutdown_delay` is unchanged.

When a setting has values in several places, the variable wins over the file, and the file wins over the default. A key that the server doesn't recognize prevents startup, and the error points to the key's location.

Three labels restrict where a setting may appear:

| Label | Meaning |
| --- | --- |
| File only | No variable exists for the setting. |
| Environment only | Putting the setting in the file stops the server from starting. |
| `bedrock` only, and similar | The setting belongs to one provider, store, or secret manager. Setting it while another is in use stops the server from starting. |

Values have fixed formats too. A list is a YAML list in the file but a comma-separated string in a variable. A duration pairs a number with a unit, as in `30s`, `5m`, or `1h`. An integer consists of plain digits, without a sign, a leading zero, or an underscore.